The clinical-note-extract skill in Anthropic's anthropics/healthcare repository dispatches on `check.kind` when it validates a field. A `range` check compares `value` with `[min, max]` and `unit` with `check.unit`, then attaches `range_flag`. A `date` check confirms that `value` parses as a date and attaches `date_ok`. The `pattern` and `enum` checks perform a match and attach `check_ok`. For any other kind, or for a field with no `check`, nothing is attached.